Marcus maintains a web application that has passed ordinary code review many times. A colleague tells him there is nothing to worry about until the most advanced AI models reach the public, and Marcus wonders whether that is right.

Anthropic's post "Preparing your security program for AI-accelerated offense" says otherwise. According to Anthropic, it was already the case when the post appeared that publicly available models below the level of Claude Mythos Preview could find serious vulnerabilities that traditional reviews had missed for long periods. By that account, the capability was in public hands already, and a history of clean reviews does not show that serious flaws are absent.

The post also states that "this works both ways." Attackers can use AI to move faster, and so can defenders who adopt AI tools to secure themselves, an option open to maintainers like Marcus.